A news publisher's editors search the photo archive by asking Claude, which reaches an internal MCP server through a Claude Enterprise MCP tunnel. The infrastructure lead wants that tunnel served from two clusters, and she wants to be able to change the authority that signs its certificates later without hitting a ceiling.

Her goal calls for sharing the publisher's own certificate authority (CA) between the clusters. A tunnel holds at most two CAs, and each install of the tunnel stack that uses a setup token adds one. One shared CA keeps room for the new CA during a replacement. On Helm, the `tunnel-ca` Secret holds her own CA, and its name changes when she replaces that CA. Connect tokens follow the opposite advice: each install gets its own, so that revoking one leaves the others connected.